**I'm new to the Claude Cookbooks repo. If my pull request triggers a notebook review, will Claude be told to go hunting through the rest of the repository and comment on other people's notebooks too?**

The instructions say the opposite. The `notebook-review` command in Anthropic's anthropics/claude-cookbooks repository, defined in `.claude/commands/notebook-review.md`, opens its body with a restriction marked **IMPORTANT**: "Only review the files explicitly listed in the prompt above. Do not search for or review additional files." That rules out two things, looking for more files and reviewing them. If the prompt names one Jupyter notebook and one Python script, those two files are the whole scope of the review that Claude is asked to perform.